Priya opened Claude Code through her company's gateway after updating, chose the `best` alias, and noticed she was still talking to the previous Fable model while a freelancer friend already had the newer one.

This was intended. Claude Code 2.1.257 (September 1, 2026) added Claude Fable 5.1, model ID `claude-fable-5-1`, and made it the default Fable model. It launched with a 1M context window at $10/$50 per Mtok (million tokens), with cache reads at $0.25/Mtok for this model.

Sessions on the Claude apps gateway were the exception. There, the aliases `fable` and `best` kept resolving to Fable 5 for the time being, because gateways not yet configured for Fable 5.1 reject it. To use the newer model in such a session, Priya runs `/model` and picks Fable 5.1 explicitly.